# Design note: co-developing `deploy-kit` and `secrets-vault` for Claude Code

**Context.** `deploy-kit` is a Claude Code plugin that depends on a second plugin, `secrets-vault`, with the version constraint `~2.1.0`. Both change in the same week, and testing shouldn't wait on a marketplace install.

**Decision.** During development, Claude Code is started from the shell with both plugins loaded through `--plugin-dir`:

```bash
claude --plugin-dir ./secrets-vault --plugin-dir ./deploy-kit
```

Claude Code accepts the on-disk `secrets-vault` as fulfilling the entry in `deploy-kit`'s `dependencies` array, which removes the need for a marketplace install.

**Folder layout.** Both plugin directories go under one parent folder that isn't a plugin. Developers on Claude Code v2.1.265 or later can then give `--plugin-dir` the parent once, and it loads as a folder of plugins. Anyone on an earlier version uses the two-flag command above.

**Manifest effects.** The working copy of `secrets-vault` doesn't need a `version` in `plugin.json`, since Claude Code doesn't check constraints against a local copy. If the dependency entry later gains a `marketplace` field, it still matches the local copy on Claude Code v2.1.242 or later.

**Known gap.** A passing local session says nothing about whether `~2.1.0` will resolve for users, because the range is never evaluated locally. For a git-backed dependency, the constraint resolves against git tags on the repository hosting `secrets-vault`. Its releases have to be tagged for `deploy-kit`'s range to resolve, so tagging is a separate task on the release plan.